The maintainer of an open-source charting library wants an agent that works with the project's GitHub account. His first draft wraps each GitHub call by hand in Java.

Claude Managed Agents lets an agent declare an MCP server, an external server at a URL that supplies tools. In the Java SDK (`beta()` namespace), the declaration goes on `AgentCreateParams.builder()` through `addMcpServer`, with a name and a URL. The class comes from `com.anthropic.models.beta.agents`.

```java
import com.anthropic.models.beta.agents.BetaManagedAgentsMcpToolsetParams;
import com.anthropic.models.beta.agents.BetaManagedAgentsUrlMcpServerParams;

var agent = client.beta().agents().create(AgentCreateParams.builder()
    .name("GitHub Assistant")
    .model(BetaManagedAgentsModel.of("claude-opus-5-6"))
    .addMcpServer(BetaManagedAgentsUrlMcpServerParams.builder()
        .name("github")
        .url("https://api.githubcopilot.com/mcp/")
        .build())
    .addTool(BetaManagedAgentsMcpToolsetParams.builder()
        .mcpServerName("github")
        .build())
    .build());
```

The `addTool` entry gives the agent that server's tools. Credentials stay out of the declaration and go in a vault that the session attaches. Agents are persistent, so this call belongs in setup code.